Reading memories, deleting them, redacting their versions and deleting the whole store all stay possible after a memory store has been archived. What stops working is attaching the store to new sessions, creating or updating the memories inside it, and updating the store. These limits describe the archived state of the agent memory container that the Anthropic Terraform provider manages as `anthropic_beta_memory_store`.